**Q: `growth-pulse` and `content-strategy` in the Small Business plugin: required connectors?**

In Anthropic's Small Business plugin, `growth-pulse` requires HubSpot plus one revenue source for its connected path. Its optional connectors are Mailchimp, PayPal, Shopify, Square, Stripe and TikTok Ads, and with nothing connected it works from CSV exports.

`content-strategy` requires either QuickBooks or PayPal. Shopify and Square are optional, and its zero-connector fallback is a sales CSV.

"Required" applies only to the connected path, where the skill reads from linked tools. The CSV fallback for each skill is always available, so neither one is blocked when those tools are missing.